**The vulnerability detection agent pipeline**

The vulnerability detection agent, published in the Claude Cookbook on April 22, 2026, is a four-stage pipeline built with the Python Claude Agent SDK: threat model, find, triage and report. The threat model runs as one multi-turn `ClaudeSDKClient` session. Find, triage and report are three one-shot `query()` calls. Claude Code's built-in file tools do the exploration of the code. The notebook runs against `canary.c`, a small file with planted bugs, and any real target requires authorization to assess it.